**Our signed URLs are long and need several headers. Will Claude accept them for connector file transfers?**

It will within fixed sizes. In the experimental MCP files extension (`io.modelcontextprotocol/files`), a target is the entry that tells Claude where to send or fetch a file. Its URL can be up to 8,192 bytes. It can have up to 16 headers, with names up to 128 bytes and values up to 4,096 bytes.

What happens past those limits depends on the direction, and it is the same for URLs and headers. For an upload, Claude refuses the upload request, which is the response in which your server asks for the file. For a download, Claude leaves the file out.